The owner of a regional music festival, Ingrid, knows exactly what she wants: more early ticket sales. She does not know how to express that in a form the person building her Snapchat ads can act on.

Translating a goal like hers is the job of `snapchat-ads-campaign-planning`, one of the skills in the Snapchat Ads – Automations.app plugin in the Claude marketplace. The skill turns a business goal into a Snapchat Ads campaign brief with four parts: an objective, an ad-set optimization goal, a KPI (key performance indicator) and a landing experience. Ingrid starts from what she already has, the goal of selling early tickets. She adds the plugin to Claude and gives that goal to `snapchat-ads-campaign-planning`. The resulting brief, with its objective, optimization goal, KPI and landing experience, is the document she can hand to her ad builder.